An alert fired in a print-shop order assistant's monitoring channel 30 seconds after a customer was approved: one of four items hadn't switched on. By the time anyone looked, it had.

The threshold was too tight for Enterprise Frontier Safeguards (EFS) on Claude Platform. For a customer that the platform marked for EFS, all four features usually become `active` within seconds of Anthropic's approval, but it can take a few minutes. The four are `data_retention_exemption`, `cmek`, `storage`, and `human_review_exemption`, each with its own `status` under `programs.efs.features` on the customer's user profile.

The monitor should allow for those few minutes before it raises an alarm, and retrieve the profile again with `GET /v1/user_profiles/{id}` to see whether every feature has reached `active`.